The 1.1x multiplier for US-only inference, triggered through `inference_geo` on Claude 4.6 and later models, reaches every token pricing category: input tokens, output tokens, cache writes and cache reads. On Claude Opus 5.6, standard prices of $4 input, $20 output and $0.20 per cache read (each per million tokens) become $4.40, $22 and $0.22. Claude Haiku 5.5 charges higher prices for prompts over 100,000 tokens, and the multiplier applies to those higher prices too.